**Q: I assumed anything in an `ext-` repo for MCP was finished and stable. A coworker says the repo name tells me nothing about maturity. Who's right?**

Your coworker. Under SEP-3392 (Extension Lifecycle, created 2026-09-25), an official Model Context Protocol extension lives in a repository named `ext-<area>`, and that one repository MAY hold several related extensions. Those extensions MAY sit at different maturity stages, so an Experimental one and a Stable one can share a repository. The `ext-<area>` name carries no stage, and it stays the same when an extension inside it moves from one stage to another. To learn a particular extension's stage, look at the directory that holds its specification, such as `specification/beta/` or `specification/stable/`.